**Reduced motion and mod shaders in the Claude Desktop Code tab**

Reduced motion keeps any shader from running in the Desktop app's Code tab. A Claude Code mod animates its backdrop by wrapping an `Svg` in a `Shader` element (Claude Code v2.1.326 or later in the Code tab), and when the shader can't run, users see the `Svg` alone. Because this one preference blocks every shader, check it before any other cause. If you don't need reduced motion, turn it off in your system settings, then open the Desktop app's **Settings > General** and set **Motion** to **System**.